When several sources estimate a market's size differently, a pitch deck slide can show them all: one table row per source, followed by a consensus or summary row. Copying a single source's number into that summary row is not enough, since the consensus has to be calculated from the individual estimates. This approach to multi-source market sizing and total addressable market (TAM) slides comes from the Content Mapping Reference in the pitch-deck skill of Anthropic's Pitch Agent plugin (anthropics/financial-services).